**Five browser calls in one response, and only two ran. How many results do I owe?**

Five. When you execute the Claude API's browser toolset (`browser_toolset_20260801`) by hand, Claude often places several calls in a single turn. Run them in the order given, then send one `tool_result` per call in the next `user` message, each echoing `"toolset_name": "browser"`. Leaving any call unanswered gets the next request rejected, and that includes calls you skipped.

Suppose the second call failed. The first gets its normal result, and the second gets `is_error: true` with a description of the failure. The third, fourth and fifth are not run, yet each still needs a result with `is_error: true` and the exact text `Not executed: an earlier action in this turn failed.`